**Finding the agent definition behind a thread**

When you need to know which agent definition applied to a Managed Agents session thread, the thread object in the Claude API (beta) already contains it, resolved and captured as it stood when the thread was created. The shape varies, so check the nested `type` first. It will be `"agent"`, `"advisor"` or `"inline"`, and each type carries a different set of fields. This creation-time snapshot is stored in the thread's `agent` field.